Safety Cases are the flagged cases that Anthropic's automated safety monitoring finds. Under Enterprise Frontier Safeguards (EFS), the beta Zero Data Retention offering for eligible organizations using Claude's most capable models, Anthropic sends them to the organization. The organization then receives each case, investigates it, and responds. Anthropic Human Review is always off with EFS, so the reviewing is done by the organization's own team.